An unchanged bill says nothing about whether a Claude API application still gives the same answers after a speed-up. A per-call setting or a trimmed prompt might leave spending where it was while shifting what the model writes, because "adds no cost" covers dollars alone. Until the project's eval (its test of answer quality) has been run on the change, the accurate way to present a low-risk option is to name the check that would confirm it and to call it "least likely to change the answers".